An engineering program manager at a utility company is drafting a roadmap for clearing out years of accumulated shortcuts in old software. He needs a list of workstreams and wants to see where an AI coding tool could take part.

Anthropic's code modernization page lists five ways teams are using Claude Code to eliminate technical debt faster, technical debt being that backlog of outdated or expedient code:

1. Legacy system analysis
2. Systematic transformation
3. Automated testing and validation
4. Security and compliance updates
5. Documentation generation

The list suits a roadmap because Anthropic says Claude Code transforms every stage of the modernization journey. The manager can give each item a row: studying the old system, converting it to current frameworks, testing refactored code, patching vulnerabilities, and writing documentation for code that has none.